**Which compliance certifications does Anthropic hold for Claude for Work and the API?**

*Question:* I'm new to vendor reviews and was asked to list what Anthropic is certified for. We're looking at Claude for Work and maybe the Anthropic API. Is there a short list?

*Answer:* There are four compliance credentials that Anthropic maintains for its commercial products, such as Claude for Work and the Anthropic API:

- HIPAA-ready configuration (BAA available)
- ISO 27001:2022 (Information Security Management)
- ISO/IEC 42001:2023 (AI Management Systems)
- SOC 2 Type I & Type II

Keep the scope in your notes: this list is about the commercial products. Consumer products such as Claude Free, Pro and Max are addressed separately. Copies of the compliance documentation can be requested through Anthropic's Trust Portal.